To get Rosetta or FoldX energies, or dedicated aggregation, solubility and T-cell-epitope predictions, for a panel of designed miniproteins, a team has to install those tools in its image and describe them in its `TOOLS.md` file. The skill picks them up once both steps are done. Before then, these physics-based and licence-gated checks appear in the dossier's "not checked" list. That arrangement is described in the guide for Binder Gauntlet, published in the anthropics/life-sciences repository on GitHub.